**Briefing: X Ads by Markifact**

X Ads by Markifact is a plugin in the Claude marketplace, listed at claude.com/marketplace/plugins/x-ads-by-markifact. Its stated purpose is to let a user create, manage and report on X Ads, also called Twitter Ads, from within Claude.

The listing attributes the work to Markifact's X Ads (Twitter Ads) MCP, its name for the component that acts on the user's advertising. The capabilities below are the listing's own claims, and they line up with the three verbs in the plugin's purpose.

**Creating.** The MCP builds campaigns, ad groups and ads. Four ad formats are named: text, image, video and carousel.

**Managing.** Budgets, targeting and audiences are the three things that the MCP is said to manage.

**Reporting.** The MCP pulls reports for X Ads, so a user can cover reporting in Claude alongside creation and management.

One condition applies across the creating and managing work. In the listing's words, "Every change waits for your approval." A new carousel ad, a revised budget and an adjusted audience are all changes, so by that description each of them is held until the user approves it. The listing says "every" and names no exception for any ad format or type of setting.